**`MCP_DISCOVERY_CACHE_MAX_STALE_S` in Claude Code**

`MCP_DISCOVERY_CACHE_MAX_STALE_S` sets the maximum age, in seconds, of an entry in Claude Code's MCP (Model Context Protocol) discovery cache. The default is 14400 (4 hours), and Claude Code caps the value at 7 days. If an entry is older than this at a start, Claude Code discards it and connects the server at startup, just as it does with the cache off. Before v2.1.238, the default was 86400 (24 hours) and there was no cap.